**How to deploy the Model Builder managed agent**

These steps apply to the Model Builder template in the GitHub repository anthropics/financial-services. The template shares its source with the `model-builder` Cowork plugin; the directory `managed-agent-cookbooks/model-builder` is the Managed Agent cookbook, the form used with `POST /v1/agents`.

1. Work from the template's own directory, `managed-agent-cookbooks/model-builder`. The deploy script is called by a relative path that climbs two levels.

2. Export three environment variables: `ANTHROPIC_API_KEY`, `CAPIQ_MCP_URL` and `DALOOPA_MCP_URL`. The last two are the URLs of the MCP (Model Context Protocol) connections for CapIQ and Daloopa.

3. Run the script with the slug `model-builder`:

```bash
export ANTHROPIC_API_KEY=sk-ant-...
export CAPIQ_MCP_URL=... DALOOPA_MCP_URL=...
../../scripts/deploy-managed-agent.sh model-builder
```

The script uploads the skills, creates the leaf workers (the subordinate workers that each handle a part of the job), and sends the resolved configuration to `POST /v1/agents`.

4. Open `steering-examples.json`, which ships with the template, to see example steering events for the agent.

**Which worker touches CapIQ and Daloopa**

Of the three leaf workers, only `data-puller` has connectors. Its links to CapIQ and Daloopa are read-only, and its tools are limited to `Read` and `Grep`. The other two workers, `builder` and `auditor`, list no connectors at all.